When an agent's task depends on one particular library release, a Claude Managed Agents (beta) cloud environment can request that release by number. SQLAlchemy from `pip` takes a double equals sign, `"sqlalchemy==2.0.30"`. Express from `npm` and hyperfine from `cargo` take an at sign, as in `"express@4.18.0"` and `"hyperfine@1.18.0"`. Rails from `gem` takes a colon, `"rails:7.1.0"`. For comparison, an `apt` entry can be simply `"graphviz"`, and a `go` entry looks like `"golang.org/x/tools/cmd/goimports@latest"`. All of these strings go in the environment's `packages` field.